**Commit message: add advisor checkpoint to the refactoring agent only**

Scope: one Python agent with an Opus executor and the advisor tool (Messages API, beta header `advisor-tool-2026-03-01`). The executor performs the task and may consult a stronger advisor model.

```python
OPUS_CHECKPOINT = """Call advisor for design, architecture, and risk questions where you won't touch a file. If your response would be analysis or a recommendation with no other tool calls, call advisor first. That judgment call is exactly where a second opinion is highest-value. (This does not apply to simple factual lookups or arithmetic; those you answer directly.)

Hard rule: your first write_file, edit_file, or state-changing bash call on a task must be preceded by an advisor call in the same or an earlier turn. Read-only orientation commands (ls, cat, grep, find) are not state-changing. This is a checkpoint, not a difficulty judgment. It applies to one-line edits too."""
```

**Why.** Opus executors usually need no extra advisor prompting, and this text is reserved for observed under-calling. Our logs show this agent recommending module boundaries without a consult, and several of those recommendations were later reversed. The first paragraph targets such file-free judgment calls. Its parenthetical exception for lookups and arithmetic appears only in the Opus text; Anthropic's coding block for Claude Haiku 4.5 has the same instruction without it.

**Why not every Opus agent.** Anthropic tested a close variant and saw pass rates rise roughly 7 to 10 percentage points on under-calling tasks, alongside over-calling where the first action needs no planning. A mixed workload ended roughly flat.

**Expectations.** The sentence exempting `ls`, `cat`, `grep` and `find` was written after measurement, so those figures do not describe this exact wording. The roughly 7.5-point Haiku coding gain carries the same qualification.

**Untouched.** Our Haiku 4.5 agent does predominantly coding work and keeps the alternative Haiku block.